`CacheControlEphemeral` is the argument of `.cacheControl(...)`, the Claude Java SDK method that marks a request's content for prompt caching. The method exists on `TextBlockParam.builder()`, on `Tool.builder()` and at the top level of `MessageCreateParams.Builder`. To confirm that caching works, read `cacheCreationInputTokens()` and `cacheReadInputTokens()` from `response.usage()`.

```java
// top level, on MessageCreateParams.builder()
.cacheControl(CacheControlEphemeral.builder().build())

// after the call
System.out.println(response.usage().cacheCreationInputTokens());
System.out.println(response.usage().cacheReadInputTokens());
```